Filling a pitch deck template means deciding which pieces of source data belong in which parts of the slides, and templates differ in design. Guidance for that mapping, written to hold for any template rather than one particular layout, appears in Anthropic's anthropics/financial-services repository on GitHub. The Pitch Agent plugin there includes a pitch-deck skill, and among that skill's reference files is `slide-templates.md`, titled "Content Mapping Reference," which calls its own process "template-agnostic."